Trade secret mode in the infringement-triage skill, part of the ip-legal plugin in Anthropic's claude-for-legal repository, applies the Defend Trade Secrets Act (18 U.S.C. § 1836 et seq.) for federal purposes. At the state level it applies the relevant state's UTSA (Uniform Trade Secrets Act). In jurisdictions the skill treats as non-UTSA, it uses the state's common-law test instead; the skill names New York and Massachusetts among them.